`~/.claude/plugins/config/claude-for-legal/litigation-legal/CLAUDE.md` is the file that every skill in the litigation-legal plugin, from Anthropic's claude-for-legal repository, reads first. It is the house practice profile for in-house litigation counsel. The plugin's README advises updating the file when the user's risk appetite changes or when new outside counsel is brought on, and adds: "don't paper over it in individual matters."